**Q: Claude just showed up in one of our public Slack channels and nobody in the channel remembers inviting it. Can I check whether an admin did that?**

Search the Compliance API feed (GET `/v1/compliance/activities`) for `ccr_slack_channel_joined`. That activity records that Claude's Slack app joined a public Slack channel at the request of an organization administrator.

It carries `slack_channel_id`, the channel that the app joined, with a value such as "C01ABC...", and `slack_team_id`. Compare `slack_channel_id` with your channel's ID to find the matching event.

```
GET /v1/compliance/activities?activity_types[]=ccr_slack_channel_joined
```

The activity is defined by two conditions: the channel is public, and the join happened because an organization administrator requested it.